**Q: One of our users has an enforcement action on their profile in Claude's User Profiles API, and the next step just says "verify". What are they supposed to do with that?**

An enforcement action is a limit Anthropic has placed on the entity a user profile represents and not yet resolved. Its next step is expressed as `UserProfileEnforcementActionNextStep`, whose defined value is `"verify"`. That value means the end user can clear the action by passing an identity check.

More values may be added, so your code should be ready for something other than `verify`. Read any next-step value you do not recognize as `null`.